Conversation retention in Claude Enterprise follows the policy that the organization itself has set. When administrators want to get those retained conversations out, they export them through the Compliance API. Teams doing security monitoring can draw on two features: Audit Logs, and the activity logging that the same Compliance API supplies.